**Review Comments on a Claude API Cost-Reduction Pull Request**

A developer ran the `/claude-api cost-optimize` workflow and submitted this list of proposed changes:

```
1. Drop a model tier and lower effort (single diff)
2. Add prompt caching on the static prefix
3. Client-side prune of old tool results from conversation history
```

**On item 1: split it.** Model choice and `effort` are two levers, and the workflow wants one diff for each. Bundled together, a shift in cost or quality cannot be attributed to either one.

**On the numbering: reorder.** This list looks copied from the shortlist table, which carries the caption "ranked by savings ceiling, not application order" precisely so that nobody reads it as the diff sequence. Diffs are numbered with free wins first (levers that cut cost without cutting output quality, such as caching), effort and budgets second, and model choice third. The effort and model diffs therefore belong at the end, in that order.

**On all items: status is missing.** Mark each diff *applied and measured*, *proposed* or *needs an eval*. Any diff claiming the first tag has to show expected against measured cost per task, plus whether the pass rate held.

**On item 3: consult Preserved thinking.** The prune rewrites conversation history. Whenever a plan includes a lever that edits history, `system` or `tools`, Anthropic's Preserved thinking page is required reading. On models that run the preserved-thinking check, a client-side edit of earlier turns invalidates later thinking, so confirm the prune against that page before keeping it in the plan.